The `jti` claim makes an assertion single-use in Claude Platform's Workload Identity Federation. Once a JWT carrying a given `jti` has been exchanged, Anthropic rejects a second exchange with that same value for the same issuer as a replay. Assertions that have no `jti` claim fall outside this check. Whether the check runs is controlled by the issuer's `check_jti` field, which is enabled by default.